# Reference note: how Claude usage features differ by plan

The Claude plans are Free, Pro, Max, Ultra, Team and Enterprise, and the number of messages a person can send varies among them. Several features for stretching or tracking usage also depend on the plan, and they follow two different dividing lines.

**Paid plans: context across conversations.** Users on Pro, Max, Ultra, Team and Enterprise can prompt Claude to search previous conversations and reference relevant information in a new chat, which avoids supplying the same information repeatedly. They can also use Claude's memory and project summaries to build context across conversations.

**Plans with limits to monitor.** Here the two kinds of Enterprise plan, seat-based and usage-based, are treated differently.

| Plan | What Settings > Usage offers |
|---|---|
| Pro, Max, Team, seat-based Enterprise | Progress bars for five-hour session and weekly limits |
| Ultra | Progress bars, but verified accounts won't see a five-hour session limit |
| Usage-based Enterprise | Tracking of consumption |

The page is located at claude.ai/settings/usage.

**Usage credits.** Credits can be enabled on Pro, Max, Ultra, Team and seat-based Enterprise. For these plans, the usage settings page also shows how much of the plan's limit has been used.

**Usage-based Enterprise.** An organization on this plan has no specific usage limits. It is charged according to what it consumes, so a member who asks where their weekly limit is should be told that the plan works by consumption, which Settings > Usage tracks.